When an organization wants Anthropic's Claude models shaped by its own data, and wants that customization done privately, Amazon Bedrock is a service that allows it. Fine-tuning is one technique for the purpose, and Retrieval Augmented Generation (RAG) is another. Both belong to the customization options that Amazon Bedrock, a fully managed service offering foundation models through one API, gives its users.